Two lawyers compare notes. One checks each launch against a fixed list of headings; the other has never written a list and asks what a setup interview would record for him. The cold-start-interview skill of the product-legal plugin, in Anthropic's claude-for-legal repository, fills the Review framework section of the practice profile with categories checked on every launch, each noting what is checked and what triggers escalation.

For the first lawyer, the skill tells Claude to use her own categories, extracted from her seed documents (past launch reviews) and the interview. For the second, it tells Claude to offer the 7-category framework from the launch-review skill. That is an offer: the skill also warns against inventing a framework a company doesn't use, and says ad hoc reviewing should be recorded as such. The chosen categories become the section headings of every `/launch-review` memo.